A startup's chief operating officer is puzzled. Claude has updated her deal's checklist for weeks without hesitation, yet it paused with a question when she asked for a memo declaring the closing conditions met.

The closing-checklist skill in Anthropic's claude-for-legal corporate-legal plugin explains the difference in the message it shows to users whose role is Non-lawyer. Certifying that closing conditions have been satisfied, or producing a closing memo asserting this, "has legal consequences — it's the signal that drives funds flow and post-closing obligations."

That consequence is the stated reason for the skill's gate. For a non-lawyer, Claude is told to ask whether an attorney has reviewed the certification, and to hold back the final "ready to close" version until it receives an explicit yes. Status tracking and "what's blocking" reports fall outside the gate, which is why her earlier updates went through.